**What's the exported `Params` field on the Go tool runner for?**

*Spotted it while poking around. Am I meant to touch it?*

Yes. On the beta tool runner in Anthropic's Go SDK, `Params` is public so that your code can adjust the next request sent to the Claude API. It pairs with stepping: `NextMessage()` moves the conversation forward one step at a time, and `All()` iterates over each message. Either one lets you read a message, inspect or validate it, and then change `Params` before the runner sends the following request. `RunToCompletion()` is the one-shot alternative that runs until Claude gives a final response, so pick a stepping method when you want to act between turns.